# Customer Token and Agent Token in Zoom Cobrowse: A Comparison

Both participants in a Zoom Cobrowse SDK session authenticate with a JSON Web Token (JWT). The Cobrowse get-started guide in the partner-built Zoom plugin for Claude (anthropics/knowledge-work-plugins) has the customer page and the agent page request their tokens in nearly the same way and then use them differently.

**What they share.** Each page sends a POST request with `Content-Type: application/json` to the token service that the developer runs. The body carries `role`, `userId` and `userName`, and the page reads `token` from the JSON response.

**Where they differ.**

| | Customer page | Agent page |
|---|---|---|
| `role` | `1` | `2` |
| Example `userId` | `'customer_' + Date.now()` | `"agent_" + Date.now()` |
| Example `userName` | `'Customer'` | `"Support Agent"` |
| Where the token goes | The `sdkToken` field of `session.start` | The `access_token` query parameter of an iframe URL |

The customer page passes its JWT to the session object returned by `ZoomCobrowseSDK.init`, and that call begins the cobrowse session:

```javascript
session.start({ sdkToken: token });
```

The agent page places its JWT in the address of the Zoom-hosted agent portal and assigns that address to an iframe:

```javascript
const iframe = document.getElementById("agent-iframe");
iframe.src = `https://us01-zcb.zoom.us/sdkapi/zcb/frame-templates/desk?access_token=${token}`;
```

In the guide's agent example, the token request and the iframe assignment both sit inside a function named `connectAgent()`, which is called when the page loads.